Several changes were made to a Claude API workload, and one of them raises the cost per task. If the summary presents only the quickest, dearest configuration, nobody can tell what the changes that added no cost achieved. Their effect becomes visible once two results sit side by side: the best at no more than today's cost, and the best within the user's cost limit. Opening with the expensive configuration and leaving out the first of those results is the mistake called "leading with the paid lever".